# Field guide: telling three Claude integrations on AWS apart

An inherited repository that calls Claude through AWS uses one of three integrations: Claude Platform on AWS, which Anthropic operates, or one of two Amazon Bedrock integrations that AWS operates, named `bedrock-mantle` and `bedrock-runtime`. Four clues identify which one.

**The hostname and path.** `aws-external-anthropic.{region}.api.aws` with `/v1/{endpoint}` paths is Claude Platform on AWS serving the Claude API. `bedrock-mantle.{region}.api.aws` with `/anthropic/v1/messages` is Bedrock's Messages API. `bedrock-runtime.{region}.amazonaws.com` serves Converse and InvokeModel.

**The model string.** The same model is written three ways:

```text
claude-haiku-4-5                           Claude Platform on AWS
anthropic.claude-haiku-4-5                 bedrock-mantle
anthropic.claude-haiku-4-5-20251001-v1:0   bedrock-runtime
```

The `bedrock-runtime` form also takes an inference profile prefix, either `us.` or `global.`. A model ID with no prefix at all points to Claude Platform on AWS.

**The signing name and IAM policy.** SigV4 is AWS's request-signing scheme, and each signature names a service. That name doubles as the IAM action namespace. It is `aws-external-anthropic` for Claude Platform on AWS, whose policies also need two STS actions. The Bedrock names are `bedrock-mantle` and, for the runtime integration, plain `bedrock`. Code that sends an API key in place of a signature uses an Amazon Bedrock API key on Bedrock. Moving it to Claude Platform on AWS takes a new key issued for that platform, together with the IAM permissions to use it.

**The stream parser.** An AWS EventStream decoder belongs to `bedrock-runtime`. A server-sent events (SSE) parser is ambiguous, because `bedrock-mantle` and Claude Platform on AWS both stream SSE, as the Claude API does. In that case the hostname settles the question.